**Backslash insertion in subagent reports**

Backslash insertion is one of two changes that Claude Code's subagent output scan can make to a subagent's final report before Claude reads it. The scan puts a backslash into text that imitates Claude Code's own output. Examples are a `<system-reminder>` tag and a line that starts with `Human:` or `Assistant:`. With the backslash in place, the imitation reads as ordinary text and isn't mistaken for part of the conversation.